Claude for Teachers has training turned off for verified teacher accounts. Anthropic's changelog puts it in one sentence: "Training is off for verified teacher accounts." The statement is tied to verification, the same condition that makes Claude for Teachers free for K-12 educators in the US and gives them premium Claude capabilities, teaching skills, and a link to evidence-based curricula.